**My automation library's exceptions include full local paths. If I let them bubble up from a driver member, does the SDK clean them before Claude reads them?**

It leaves them in. The browser toolset in the Anthropic Python and TypeScript SDKs (beta) doesn't hide local paths in a member's error text, in the line that an action like `left_click` returns, in a failed download's error, or in a dismissed dialog's message.

Catch exceptions inside your members, then raise `ToolError` (throw it in TypeScript) with text you wrote yourself. Watch your checks as well: a `ToolError` from your URL policy, file policy or `confirm` callable reaches Claude as written, so keep local paths out of those messages.